Someone who runs a Dagster+ deployment may want to look into a problem and then do something about it while working in Claude. The Claude marketplace lists a plugin for that purpose, one that supports both investigating issues in the deployment and taking action there. That plugin is called Dagster+ MCP, and it can be added through the "Add to Claude" link on its marketplace page.